# Outdated server encryption and Cowork shell commands

When a Cowork task runs on your computer, Claude executes its shell commands inside a virtual machine (VM). The network settings determine which hosts those commands can reach, but from January 4, 2027 an allowed host can still pose a problem because of its encryption. Starting on that date, shell commands might not connect to a server that supports only finite field Diffie-Hellman key exchange or DSA keys. The condition concerns what the server offers: the affected servers are the ones limited to those older methods.

PostgreSQL clients need separate attention, because the outcome for them can differ from an ordinary failure. A client such as `psql`, run in a Cowork task against one of these servers, might connect without encryption instead of failing to connect. A query that returns results therefore doesn't show that the session was encrypted. Setting `sslmode=require`, or a stricter value, prevents the unencrypted connection.

For most servers, the remedy lies on the server side. SSH, SFTP and HTTPS servers should be checked to see whether they support only finite field Diffie-Hellman key exchange or DSA keys, and updated if they do. Repositories on Azure DevOps and AWS CodeCommit are handled differently: tasks should use their `https://` URLs in place of SSH remotes.

The wording of the change is "might" in both directions. A command aimed at an outdated server might not connect, and a PostgreSQL client might fall back to an unencrypted session, so neither result should be assumed in advance for a particular server.